**What does "AI fluency" actually mean?**

In Claude Academy's "AI Fluency: Framework & Foundations" course, AI Fluency has a specific definition: it is the ability to collaborate with AI systems in ways that are effective, efficient, ethical, and safe. All four qualities belong to the definition. Effectiveness and efficiency sit beside ethics and safety, so a person who works with AI quickly but unsafely does not match the whole description. The term describes a capacity for collaboration, which fits the course's wider emphasis on people and AI working together instead of on AI purely as a technology.